**Q: The Claude Tag API says my new domain entry duplicates another one, but I listed the hosts in a different order. Shouldn't that count as distinct?**

It doesn't. The Claude Tag API (beta, Claude Enterprise organizations only) ignores the order of the lists inside `match` when it compares a Bundle's domain entries, the entries that allow or block requests to hosts. If the Bundle already holds an entry with the same `match` and the same `action`, the request fails with status `409` and the code `domain_already_exists`:

```text
another Bundle Domain of the bundle has the same match and action
```

"Bundle Domain" in that message means a domain entry. To see which entry yours collided with, read its ID from `error.details.domain_id`.